The Remote Control banner in Claude Code's VS Code extension was changed to a footer pill in version 2.1.251. The pill is shown while Remote Control is on or has failed, and it opens the session on claude.ai/code. To turn Remote Control on or off, the user runs `/remote-control`.